An HTTP 403 from `DELETE /v1/organizations/external_keys/{external_key_id}`, the Claude API's beta organization endpoint Delete External Key, can carry an endpoint-specific code in the response body. Reading `error.details.error_code` reveals it. The code that this endpoint pairs with status 403 is `sandbox_egress_restricted`, separate from the general HTTP errors that any Claude API method may also return.